`/claude-api latency-optimize` is the Claude API skill subcommand for cutting the time per completed task, judged on the wait an application's users actually feel. It has a sibling workflow, `cost-optimize`, whose job is reducing spend. The two are chosen by goal: one targets seconds and the other targets dollars. When a project cares about both latency and cost, every results table carries both columns, so each change is compared on seconds and on dollars together.

```
/claude-api latency-optimize
```